Failing both **Test setup** and the check Anthropic runs once a day is the result of two changes to a customer-owned Amazon S3 bucket in the Enterprise Frontier Safeguards (EFS) beta. One is enabling S3 Object Lock. The other is adding a lifecycle rule that archives or expires objects. An organization that needs to adjust the bucket's lifecycle rules has a single permitted way to do it, which is setting `ReviewExpiryDays`.